**`permissions` and `csp` in `_meta.ui`**

In MCP Apps, the interactive interfaces served by Model Context Protocol (MCP) servers, the UI resource holds the app's HTML and has a `_meta.ui` object that can include these two fields:

```
_meta.ui.permissions
_meta.ui.csp
```

`permissions` requests additional capabilities, such as the microphone or camera. `csp` controls which external origins the app can load resources from. Web hosts typically render the HTML inside a sandboxed iframe within the conversation, and that sandbox restricts the app's access to the parent page.